A hang after headers on `GET /v1/sessions/{id}/events` has two likely explanations in Claude Managed Agents. One is that the request went by mistake to `GET /v1/sessions/{id}/events/stream`, the long-lived Server-Sent Events endpoint. The other is a server-side stall. The paginated endpoint is a plain GET that returns immediately, so report the hang and do not treat it as a client-configuration problem.